Zero data retention has no effect on how Inference hooks file checks operate, and neither do customer-managed keys. With either in place, this Claude Enterprise beta works as it otherwise would: the details of a covered claude.ai upload go to the organization's AI security server, which can allow or deny the upload before the file is stored or reaches Claude.